Priya, a sales manager, added a package in Cowork that was supposed to let Claude reach her team's outside service. The install finished without trouble, yet Claude still has no access, and she was never asked to sign in.

Nothing is broken. To install a Cowork plugin (a package that extends what Claude can do) from a marketplace, you select it and click **Install**, but that step doesn't add or sign you in to any connector. A connector is an MCP server that gives Claude access to an external service, and it needs its own step after installation. Priya opens **Customize** in the sidebar, selects **Plugins**, opens the installed plugin, and goes to its **Connectors** tab. There she adds or connects each connector that the plugin includes.